`kubernetes/sandbox/worker.sh`, from the release archive of the self-hosted Claude Managed Agents server, starts the worker with both wrapper scripts in front of it. A custom sandbox image that runs `worker.sh` doesn't add them to the command, though `cma-with-egress` and `cma-with-repositories` must still be installed in `/usr/local/bin` and executable. Any other custom image writes the prefix out itself:

```bash
cma-with-egress cma-with-repositories ant beta:worker run ...
```